**Portability note: moving a Claude bash tool integration between clouds**

A team runs a build assistant on the Claude API with `claude-sonnet-4-6` and the bash tool, the Anthropic-provided tool through which Claude requests shell commands. The team expects to call Claude through other providers later and wants to know whether the tool will follow.

**Platforms.** The bash tool has stable status everywhere it is offered:

- Claude API
- Amazon Bedrock, and Amazon Bedrock (bedrock-runtime)
- Claude Platform on AWS
- Claude Models on Google Cloud, in both the Anthropic managed and Google managed forms
- Microsoft Foundry

**Models.** The team may also change models. Within the Opus, Sonnet and Haiku families, these support the tool:

| Family | Model IDs |
| --- | --- |
| Opus | `claude-opus-5-6`, `claude-opus-5-5`, `claude-opus-5`, `claude-opus-4-8`, `claude-opus-4-7`, `claude-opus-4-6`, `claude-opus-4-5-20251101` |
| Sonnet | `claude-sonnet-5-6`, `claude-sonnet-5-5`, `claude-sonnet-5`, `claude-sonnet-4-6` |
| Haiku | `claude-haiku-5-5`, `claude-haiku-4-5-20251001` |

**Tool entry.** The team's Messages API requests enable shell access with the current tool version, `bash_20250124`, written in Python as:

```python
tools=[{"type": "bash_20250124", "name": "bash"}]
```

**Shell hosting.** Choosing another provider doesn't move command execution there. The bash tool is a client tool: Claude only states which command it wants, in a `tool_use` block, and never executes anything itself. The team's application runs the command in a bash session that it owns, inside the team's environment. The component that hosts that session therefore remains the team's responsibility on every platform listed above.